An administrator who wants Claude unable to read the organization's email should expect to lose draft handling and the moving or labeling of messages too. The reason is that the permission behind those actions, Mail.ReadWrite, grants reading as well, so it has to go. Alongside it, revoke Mail.Read, Mail.ReadBasic, Mail.Read.Shared, MailboxFolder.Read and MailboxItem.Read in Microsoft Entra. That set is the read-email restriction for work or school accounts on Claude's Microsoft 365 connector.